Previewing, publishing and status checks for an app built by Claude map to seven tools: `cancel_request`, `get_job_status`, `get_logs`, `get_preview_url`, `get_publish_status`, `navigate_preview` and `publish_app`. They come with Floot, the Claude marketplace plugin whose listing describes a live preview that updates while Claude works and a publish step that the user takes when the app looks right.